**Skills in Anthropic's directory**

Skills are not a submission type of their own in Anthropic's directory, the catalog of plugins and connectors inside Claude. A directory listing is either a plugin bundle or an MCP connector. To publish skills, a developer places them in a plugin bundle, which is one listing for a plugin folder that may also contain commands, agents, hooks, and MCP server references.